**I thought `/tasks` in Claude Code was just a read-only list of what's still running. A subagent that already finished is showing up in mine. Bug?**

That's expected behavior. The `/tasks` list in Claude Code includes subagents that have finished, alongside each item running in the background of your current session. A subagent here means a delegated worker that does a side task in its own context and returns a summary.

The list isn't read-only either. For an item running in the background, `/tasks` lets you check on it, attach to it, or stop it. Its scope is the current session. To see separate background sessions, run `claude agents`, which opens agent view, a research preview.